Bringing Zoom cloud recordings into an application automatically once meetings have ended is the goal of one example that ships with the Zoom plugin for Claude. A developer who wants that kind of automatic ingestion can find a short outline of steps and common pitfalls in the plugin's rest-api skill. The plugin is kept in the GitHub repository anthropics/knowledge-work-plugins, in the `partner-built/zoom-plugin` directory, and the example is titled "Recording Pipeline (Webhook -> Download -> Store)".